# Reference Card: Mid-Conversation System Messages and Tool Changes

**Scope.** This card covers Claude API models with preserved thinking: Claude Fable 5.2, Claude Mythos 5.2, Claude Fable 5.1, Claude Mythos 5.1, Opus 5.5+, Sonnet 5.5+ and Claude Haiku 5.5. On these models, earlier `thinking` blocks stay valid only while everything sent before them is replayed unchanged.

**Mid-conversation `role: "system"` message.** This is a message appended to `messages` after the conversation has begun. It has system-prompt authority, so an instruction delivered in it weighs as much as a re-rendered system prompt. No thinking block is invalidated by it, and it enters the record that later blocks are verified against.

**Beta requirements on Claude Fable 5.2.**

| Content | Beta |
|---|---|
| Plain system message | None |
| `tool_addition` block | `mid-conversation-tool-changes-2026-07-01` |
| `tool_removal` block | `mid-conversation-tool-changes-2026-07-01` |
| `clear_at` (turn-scoped message) | `mid-conversation-system-clear-at-2026-08-21` |

**Deferred tool.** This is an entry in `tools` with `defer_loading: true`. Until something references it, a deferred tool sits outside the prefix that the API compares, which is why adding one to the end of the array mid-conversation is safe. A regular, non-deferred tool must never be appended once the conversation is running.

**`tool_addition`.** This block goes inside an appended system message and announces a tool that has become available.

**`tool_removal`.** This block goes inside an appended system message and withdraws a tool whose provider has gone away. The definition remains in `tools`. Should the model call the tool afterward, the application answers with an ordinary "not available" error.